The Referent plugin in the Claude marketplace connects Claude to a law firm's Referent workspace over MCP, the Model Context Protocol. According to the plugin's listing, that connection covers seven areas: clients, matters, tasks, time tracking, calendar, documents, and billing. A matter, in this list, is a piece of legal work that the firm handles for a client.